**How do I see only the failed runs of one deployment?**

*My scheduled Claude Managed Agents deployment has a long history. Must I download every run and filter client-side to find the broken ones?*

The API can filter for you. ListDeploymentRuns in Claude Managed Agents (beta) returns the run records for a deployment, one per trigger attempt, and `has_error=true` narrows the result to failures:

```
GET /v1/deployment_runs?deployment_id=...
GET /v1/deployment_runs?deployment_id=...&has_error=true
```

Put your deployment's `depl_` ID in the `deployment_id` query parameter. The first request lists its runs, and the second keeps only the failed ones. Results are paginated, so a long history may span several pages. The SDK method is `client.beta.deployment_runs.list` in Python and `client.beta.deploymentRuns.list` in TypeScript.